### Maximum VM lifetime for a Claude Code cloud session

The VM behind a Claude Code cloud session in an Anthropic-hosted environment has a limited lifespan. Inactive sessions can be paused and then reclaimed, but staying active does not keep the VM indefinitely: an active session's VM is also reclaimed, no later than 30 days after its creation. When that happens, reopening the session from claude.ai/code provisions a fresh VM.